**Removing a plugin from Anthropic's directory at any stage**

No stage of a plugin submission to Anthropic's directory locks the developer in. Someone who changes their mind before submitting, during review, or after the plugin goes live can pull it back. The place to do so is the plugin's own page, opened from **Submissions** in the developer portal at claude.ai/directory/manage. Progress decides which control appears there: **Delist plugin** for a live listing, **Withdraw submission** for one in review that has never been published, and **Delete draft** for a draft that was not submitted.